# Annotated glossary: the advice inside Claude API thinking errors

Several 400 `invalid_request_error` messages from the Claude API include a short suggestion. This glossary turns each phrase into a concrete request change.

**"thinking is disabled"**
The request turned thinking off. The phrase covers `{"type": "disabled"}` and also `{"type": "between_tools"}`, the value that only Claude Sonnet 5.5 accepts.

**"or enable thinking"**
Switch to adaptive thinking. Either omit the `thinking` parameter or send it explicitly:

```json
{"thinking": {"type": "adaptive"}}
```

Two distinct effort errors close with this phrase. One is for `xhigh` or `max` effort with thinking off on Claude Opus 5, Claude Sonnet 5.5 or Claude Haiku 5.5. The other is for a per-message effort change to another level while thinking is off. Adaptive thinking resolves either one.

**"Use effort 'high' or below"**
This is the route that leaves thinking off after the "is not supported when thinking is disabled on this model" error. Lower `output_config.effort` to `high`. The alternative is adaptive thinking, as above.

**"Use effort '{current}'"**
This appears in the "effort cannot change when thinking is disabled on this model" error. That message reports two levels: `{level}`, the one newly requested, and `{current}`, the one in effect before it. Remove the per-message change, or move to adaptive thinking.

**"Thinking defaults to adaptive mode when not specified"**
Claude Mythos Preview includes this in its reply to a `"disabled"` request. A request with no `thinking` parameter gets adaptive thinking on that model.

**"use "thinking.type.enabled" with "budget_tokens" for extended thinking"**
The same Claude Mythos Preview message names this pair as the way to request extended thinking. Here the type `"enabled"` means extended thinking, which is a different thing from the "enable thinking" advice in the effort errors.